**I heard the EULER plugin for Claude has just one referral tool, `submit_referral`. True?**

That count is too low. The EULER plugin, which the Claude marketplace lists for managing a partner program and accessing a Partner Data Lake with Claude, includes five referral tools. `submit_referral` is one of them, and the other four are `referrals`, `get_outbound_form`, `send_outbound_referral` and `resolve_referral`. Two of the five carry the word "outbound" in their names, `get_outbound_form` and `send_outbound_referral`. Together the five referral tools make up part of the 24 tools that EULER's marketplace listing names.